**Q: The Billing role is enough to approve a Linked billing app, so someone with Billing on our team can also create the app, correct?**

Those are separate rules for separate organizations. In your own Claude organization, the OAuth app (your product's registration with Anthropic) is created by an Admin, in the Claude Console. The Billing role comes in on the customer's side: approving your app takes a person who holds either the Admin role or the Billing role in the customer's organization. Anyone there with neither role can't approve. So ask one of your Admins to create the app, and tell customers to have an Admin or Billing person do the linking. Linked billing is part of Claude Platform OAuth, currently in beta.